# Decision guide: which building block serves managed-agents sessions from a self-hosted environment?

The Anthropic TypeScript SDK has three beta building blocks for serving managed-agents sessions from an environment you host yourself: a full worker, a poller and a session tool runner.

**Choose the worker when you want the whole job handled.** `client.beta.environments.work.worker({ ... })` returns an `EnvironmentWorker`, which is also exported from `@anthropic-ai/sdk/helpers/beta/environments`. It polls the environment for work. For every session it prepares the workdir and the skills, runs your tools, and keeps the work item alive until the session is done.

**Choose the worker's `handleItem()` when the item is already claimed.** An `ant beta:worker poll --on-work` script, for instance, can hand one item to a fresh process. That process does the same per-session work for that single item:

```ts
await client.beta.environments.work.worker({ workdir: '/workspace', tools }).handleItem();
```

Called without arguments, `handleItem()` reads `ANTHROPIC_WORK_ID`, `ANTHROPIC_ENVIRONMENT_ID`, `ANTHROPIC_SESSION_ID` and `ANTHROPIC_ENVIRONMENT_KEY`.

**Choose the poller and session tool runner when you need the pieces separately**, either to observe each tool call or to manage the work lifecycle yourself.

| Piece | Type | What it does |
|---|---|---|
| `client.beta.environments.work.poller({ environmentId, environmentKey })` | `WorkPoller` | Only polls. It claims work items, yields each one, and stops the item when your loop body returns. |
| `client.beta.sessions.events.toolRunner(...)` | `SessionToolRunner` | Runs the matching tool for each call the session is waiting on, posts the result, and yields a `DispatchedToolCall`. |

The session tool runner is the sessions-side counterpart to `client.beta.messages.toolRunner`. It sends no heartbeats for the work item. Heartbeats come from the worker.